The Plugins API lets Claude Enterprise organizations inventory their plugins, publish new versions from their own pipelines, and control who can use each plugin. It left beta on December 14, 2026, and the `ce-plugins-2026-09-01` beta header is no longer required. A request sent without that beta header must include a valid `anthropic-version` header.